`teach` is a `pedagogy_posture` value, set in a supervisor's guide and read by the `client-letter` skill in the legal-clinic plugin of Anthropic's anthropics/claude-for-legal repository. In this mode Claude is told not to produce the letter. It asks the student to draft it, gives feedback, and poses leading questions when the student is stuck. A model paragraph may be shown only after two attempts, and only for the section causing trouble. Claude also tracks what the student got right and wrong so that the supervisor can see progress.